Reviewing portfolio pages that her Claude API script generates, Amara has to dig through the CSS to learn which typeface was picked, and she sometimes finds several used half-heartedly. She would prefer one clear choice, announced up front.

The typography-only prompt from the Claude Cookbook guide "Prompting for frontend aesthetics" (October 21, 2025) ends with that instruction. The prompt is a block in `<use_interesting_fonts>` tags that guides fonts and leaves other design dimensions alone. It closes this way:

```text
Pick one distinctive font, use it decisively. Load from Google Fonts. State your choice before coding.
</use_interesting_fonts>
```

The design is meant to commit to a single distinctive font, to load it from Google Fonts, and to name the choice ahead of the code. Amara appends the full block to her base system prompt after a blank line, the arrangement that the guide's Python SDK notebook uses with `claude-sonnet-5-5`.